**The Account & usage dialog in the Claude Code VS Code extension**

The Account & usage dialog is where the Claude Code VS Code extension presents the plan usage breakdown available on Pro, Max, Ultra, Team, and Enterprise plans. It shows the attribution shares, which are percentages of recent usage for skills, subagents, plugins, and MCP servers, along with the recommendations. A Day and Week toggle sets the time range. The Loops rows for `/loop` and other session-scoped scheduled tasks are not part of this dialog.